**Q: Adding a brand to QuickDesign Spy Brands uses no credits, but Claude is still supposed to ask me first every time. Is that correct?**

That's correct. The QuickDesign skill tells Claude never to run `quickdesign spy add` silently and always to confirm first with an `AskUserQuestion` prompt. The add burns no user-visible credits, but it has other effects: it hits Meta Ad Library, and it creates a public database row that other users will see in their `spy brands` lists. Claude is also told to set expectations in the plan summary before running the command. That summary states the step (register the brand and fetch the first batch of ads), the cost of 0 credits, and the latency of ~10s.